An underwriting manager at a home insurer requires policyholders to trim trees around their houses to reduce wildfire risk. Checking that work means sending an inspector to each address, and the visit list keeps growing.

Claude's vision capabilities offer another route, described in the Claude Academy course on Claude with Google Cloud's Vertex AI: automate the fire risk assessment using satellite imagery instead of visiting every property. A developer sends Claude a satellite image of the property, base64-encoded in an image block, together with a text prompt. The system analyzes the image for three things: dense, close-packed trees near the residence, difficult access routes for emergency services, and branches overhanging the residence. A bare request such as "provide a fire risk score" is not the approach to take. The course uses a detailed, multi-step analysis prompt that ends in a rating from 1 to 4.